**Troubleshooting: a 400 on memory requests from a shared HTTP client**

*Symptom.* An application calls the Claude API through one hand-written HTTP wrapper. Agent and session calls succeed, but a request to redact a memory version comes back as a 400. A memory version is a snapshot of one change in a Claude Managed Agents memory store.

*Cause to check.* The wrapper may be attaching `managed-agents-2026-04-01` to every request while the memory code adds `agent-memory-2026-07-22` on top. Memory store endpoints, whose paths begin with `/v1/memory_stores` and include the version routes, use the memory header instead of the general one. Supplying the two together produces a 400.

*Fix.* Choose the `anthropic-beta` value by resource:

| Resource | `anthropic-beta` value |
| --- | --- |
| Agents, environments, sessions, vaults, deployments, deployment runs | `managed-agents-2026-04-01` |
| Memory stores | `agent-memory-2026-07-22` |
| Files (`/v1/files`) and Skills (`/v1/skills`) | none required |

The last row reflects that the Files and Skills APIs have left beta. Uploading with `POST /v1/files`, listing with `GET /v1/files` and removing with `DELETE /v1/files/{file_id}` require an API key and `anthropic-version`, and no beta header.

*After the fix.* Resend `POST /v1/memory_stores/{memory_store_id}/memory_versions/{version_id}/redact` with only the memory header. On success the version loses its `path`, `content`, `content_size_bytes` and `content_sha256`, while its actor and timestamps remain. Applications that go through the SDK get the memory header set for them on `client.beta.memory_stores.*` calls.